Mei maintains a small open-source charting library on GitHub. Her routine after opening a pull request is to refresh the checks page every few minutes, copy a failing log into a chat, patch the code, and then repeat the cycle when a reviewer leaves comments. It eats her evenings.

Auto-fix for pull requests, a cloud feature of Claude Code, replaces that loop. With it on, Claude watches the pull request and automatically responds to CI failures and review comments.

One prerequisite comes first: the Claude GitHub App has to be installed on the repository. Mei can install it from https://github.com/apps/claude and then turn auto-fix on for her pull request. She should also look over the repository's automation beforehand, because Claude can reply to review threads from her GitHub account, and those replies can set off workflows that are triggered by comments.